**Q: I gave up on showing `web_search` calls in my transcript viewer a while ago, because the Python Agent SDK never surfaced tools that run on the server. Is that still how it works?**

No. Server-executed tool calls and their results used to be silently dropped, which explains what you saw. Version 0.1.65 of the Claude Agent SDK for Python added two content block types, `ServerToolUseBlock` and `AdvisorToolResultBlock`, that surface server-executed tool calls, such as `advisor` and `web_search`, along with their results.

To show them, run 0.1.65 or later and extend the code in your viewer that branches on content block type so that it handles these two types.